**Seeing JS errors and network traffic from the Claude Office add-in**

An admin who needs JavaScript errors, the network tab or debug logs from the Claude Office add-in cannot rely on a built-in F12 shortcut or an address bar, because the embedded WebView that hosts the add-in provides neither. Tools have to be attached from the host operating system, and the procedure depends on which OS that is. Anthropic's claude-for-msft-365-install plugin gives a separate per-OS recipe in its debug command for attaching these browser devtools.